The Anthropic Terraform provider is a tool for managing an Anthropic organization and its Claude Managed Agents resources as code. It is in public beta and is pre-release software, provided under the user's agreement with Anthropic, such as the Commercial Terms of Service, and the Beta Services section of the Service Specific Terms. Anthropic warns that, as development continues, there may be breaking changes that require users to update their Terraform configurations.